`Claude_Brew Notes` looked like a fine label to the developer of a craft brewery's batch-logging app, who typed it at the top of a folder of tasting-note instructions meant for upload.

That folder is a custom Agent Skill, and the label is the `name` field in the YAML frontmatter of its `SKILL.md` file. Claude Platform sets four rules for the field:

- It has a maximum of 64 characters.
- Only lowercase letters, numbers and hyphens are allowed.
- XML tags are not allowed.
- The reserved words `anthropic` and `claude` are not allowed.

The draft has capitals, an underscore, a space and a reserved word. This version passes:

```yaml
---
name: brew-tasting-notes
description: Writes tasting notes for beer batches in the brewery's house format.
---
```

For a friendlier label, the optional `display_name` on the upload accepts up to 255 characters.